The volunteer who looks after an animal shelter's adoption website, written in PHP, wants an agent to help draft pet profiles. He copied a snippet from a Python colleague, and its dotted path means nothing in his codebase.

The Anthropic PHP SDK has its own spelling for Claude Managed Agents, the Claude Platform feature built around agents, sessions and environments. Support is in beta, and agents are reached with arrow syntax:

```php
$client->beta->agents
```

The parameter classes that go with these calls start with `BetaManagedAgents`, a family written as `BetaManagedAgents*`. For the exact class names and method signatures, he can open `https://github.com/anthropics/anthropic-sdk-php` and search the repository for that prefix instead of converting Python names by guesswork.